**Decision guide: keep or drop inherited prompt lines on Claude Fable 5.2**

System prompts written for Claude Fable 5.1 or Claude Opus 5.5 often carry lines that steer thinking or prose. Each one needs a fresh decision on Claude Fable 5.2.

**Does the prompt tell the model to treat an earlier answer as done?** The Prompting Claude Opus 5.5 guide offers two sentences for chat system prompts. They ask the model to regard its previous answer as finished and to spend its thinking on the new message. Tested by Anthropic at `high` effort, they cut Claude Fable 5.2's thinking on follow-up questions, and the model became far less likely to flag errors in what it had said before.

- If the product needs the model to keep re-examining earlier answers, omit the lines.
- In other products, first test whether the model still points out its own mistakes, and adopt the lines only after that test.

**Does the prompt ask for less thinking?** A line such as "answer directly without deliberating" usually worked on Claude Fable 5.1. Claude Fable 5.2 keeps thinking despite it at `medium` effort and above. Delete the line and lower the effort level, the setting that governs how much the model thinks.

**Does the prompt impose writing rules?** Claude Fable 5.2 obeys style rules closely. A rigid limit such as "one instruction per sentence, in 20 words or fewer" can therefore produce choppy prose. Keep the rules that still serve a purpose and remove the rest, and do this before adding any system prompt text about making reports clearer.